A product security analyst has three odd setting pairs in front of her. One triggers a startup warning, one is described in the manual, and one loads silently. She needs to know which belongs in a report and how to label it.

Under the Claude Security plugin's configuration interaction audit, a combination that is rejected, warned about, or documented is known, so Claude records it as covered and moves on. An inconsistent-combination finding is an assignment the code requires excluded but the program accepts with no error, warning, or documented description. Only her silent pair can qualify.

Each finding is classified by its traced consequence: a security feature implicitly disabled (reported under class 1, implicit disabling combinations), an enabled feature made unusable with its code still reachable, attack surface left reachable, or an undefined winner between mutually exclusive features.